A driving-school chain moves its theory-test tutor from Amazon Bedrock to the Claude API and gives the web, mobile and kiosk teams one workspace each. All three send the same highway rulebook. After the move, each team pays to store that text separately, where one stored copy used to serve them all.

The isolation boundary for Claude prompt caching depends on the platform:

- **Claude API, Claude Platform on AWS, Microsoft Foundry:** caches are isolated between workspaces, so each workspace builds its own cache, even inside one organization.
- **Amazon Bedrock, Claude Models on Google Cloud (Google managed):** caches are isolated by organization only.

On the Claude API, then, an entry written in the web workspace cannot be read from the kiosk workspace. The chain should either expect a separate write per workspace or send the shared traffic through a single workspace.